**`session_thread_id` on thread status events**

`session_thread_id` names the thread that a status event is about in Claude Managed Agents (beta). Java calls it `sessionThreadId`, PHP `sessionThreadID`, and C# and Go `SessionThreadID`. Each agent in a workflow run (the execution of an agent-written program) works in its own session thread, and status events from those threads arrive on the session's event stream. A thread belongs to a run when its `session.thread_created` event carried that run's `workflow_run_id`.